**Within 1% of the run standard**

An operation's booked run time per unit that lands within 1% of the routing's run standard looks posted, not measured, and earns the row the mark `probable_standard`. The per-unit figure is actual run hours divided by quantity completed. Since the routing and the actuals can carry different time units, both numbers are brought to one unit solely for this comparison, and the dataset keeps each value as it was written. This comparison against the routing is the first test of the backflush check in the `data-consolidate` skill of Claude for Manufacturing.